**`tool_choice` and single-call browser turns**

`tool_choice` in a Messages API request can switch off batching for Claude's browser use tool (`browser_toolset_20260801`). Setting its `disable_parallel_tool_use` field to `true` limits each assistant turn to at most one member call, such as a lone `left_click`. The setting is meant for an executor, the application code that drives the browser, that can run only one call for each round trip. The trade-off is that the same task takes more round trips between your application and the API.